Only one FP&A manager at a retailer knows how to get good monthly variance reports out of Claude, and analysts queue at his desk. The finance director wants that know-how to belong to the department.

The skill flywheel is the four-step path for this in a Claude rollout:

1. **Build:** The manager writes a skill, meaning instructions for the task, including how to analyze revenue, and shares it with teammates.
2. **Vet:** A few analysts test it to confirm that it is effective and safe.
3. **Promote:** The finance champion, the department's adoption lead, adds it to the Finance team plugin, an installable bundle that reaches every finance teammate.
4. **Spread:** Accounting adds journal-entry skills and Treasury adds daily cash management skills, forming a library. A department champion or admin screens and approves each one.